**The arms of `CallError` and `StreamError`**

`CallError` and `StreamError` both sit in the root of the `anthropic` crate, the Claude API Rust SDK. The first describes a failed call. The second describes a stream that fails after it starts.

| Type | Arms |
| --- | --- |
| `CallError` | `Api`, `Timeout`, `Connection` |
| `StreamError` | `Event`, `Timeout`, `Connection` |

The first matching arm wins, so a guarded, narrower pattern precedes a broader one.

```rust
match err {
    CallError::Api(error) if error.is_client_error() => { /* 4xx */ }
    CallError::Api(error) => { /* other responses */ }
    CallError::Timeout(error) => { /* stopped waiting */ }
    CallError::Connection(error) => { /* connection failed */ }
    _ => {}
}
```